Grounding, meaning an answer tied to the documents retrieved for it, is visible in the sample output of the Claude Cookbook's Claude and MongoDB RAG tutorial of March 6, 2024. The notebook sends `claude-opus-5-5` the user's question along with article details found by MongoDB vector search. The printed response begins, "Based on the information provided in the article titles and descriptions", and chooses Alibaba as a top technology stock pick for 2023. To support that choice, Claude cites one of the retrieved items by title: "Top 10 Technology Stocks to Buy in 2023 According to Ray Dalio".